**`client.beta.skills.delete()` (Anthropic TypeScript SDK, beta)**

`client.beta.skills.delete()` is the method in the Anthropic TypeScript SDK's beta Skills namespace that removes a Skill. Version 0.122.0, released on 2026-08-27, changed it in two ways. The call began deleting the Skill together with all of its versions, whereas earlier it was refused while any version existed. Its return type also changed to `BetaDeletedSkill`, which replaced `SkillDeleteResponse`. Code that relied on the refusal to protect a Skill's versions lost that protection with this release.